# How to Read and Answer the Counterparty Diligence Memo

Before `/ip-legal:cease-desist --send` (a skill of the `ip-legal` plugin in Anthropic's `claude-for-legal` repository) drafts a cease-and-desist (C&D) letter, it has Claude post one short memo in the chat for your sign-off. The memo covers seven items in this shape, where DJ means declaratory judgment:

```
## Counterparty diligence — [Entity Name]

- **Entity:** [name, state of formation, parent if any]
- **Size:** [headcount band, revenue band, funding stage] — [source, `[SME VERIFY]` where applicable]
- **IP portfolio:** [registered marks / patents / copyrights in adjacent classes — or "none found"]
- **Litigation history:** [prior IP cases as plaintiff or defendant — or "none found in quick pass"]
- **Counsel:** [known outside IP counsel — or "none identified"]
- **DJ-plaintiff risk:** [high / medium / low — reasoning]
- **Relationship risk:** [any customer / investor / partner / acquirer overlap — or "none identified"]
```

A list of the automatic escalations that the diligence triggers follows, and confirmation questions close the memo.

1. **Check the entity line.** The exact corporate name, state or country of formation, registered agent and `d/b/a` aliases come from USPTO / EUIPO ownership records, Secretary of State business searches and public filings. An `[SME VERIFY]` tag marks an unconfirmed source.
2. **Check the size line.** It draws on public sources such as LinkedIn, press, Crunchbase and SEC filings, and should say honestly when size could not be determined.
3. **Fill gaps or pause.** If a critical item cannot be answered, Claude is instructed to say so and ask whether you have the information or want to wait for a paralegal or outside counsel to confirm it.
4. **Reply with substance.** The skill treats a blank "ok" as worse than no confirmation. Claude is told to push back and ask whether size, prior litigation, counsel or relationship changes the calculus, and drafting does not start until you have engaged.